Tom, a backend developer, wants to move his Claude Pro subscription to yearly payments. He has set a calendar reminder for the last day of his monthly cycle, assuming a change made earlier would just sit in a queue until the month ran out.

The change isn't queued. When a Claude Pro subscriber confirms the switch from monthly to annual billing, the billing period turns annual right away. Tom can go to Settings > Billing on any day, click "Adjust plan," choose "Get Pro annual plan," review the annual price, and click "Confirm subscription." From that moment he is on annual billing. Switching mid-month doesn't forfeit the days he already paid for, since unused monthly time is automatically credited to his first annual invoice.